Six months of stored data already sit behind a board-game rules assistant on Claude Platform when its developer arranges for a key from the studio's own Google Cloud account. In the project ticket he writes that everything, old and new, will be covered as soon as the key is in place.

The ticket needs correcting. With customer-managed encryption keys (CMEK), Anthropic uses a key held in the customer's AWS KMS, Google Cloud KMS, or Azure Key Vault to encrypt certain data at rest, and that key protects only data written after it takes effect. The six months of earlier data fall outside the key's protection. Even for newer data, the product decides what the key encrypts and what stays under Anthropic's key. An accurate ticket says that the studio's key covers eligible data written from the point at which the key takes effect.